Migma, the email marketing plugin listed on the Claude marketplace, makes two claims about its email engine. The first is that the engine draws on insights from 100,000+ emails. The second is that it renders across both modern and legacy inboxes, a range that Migma describes as running "from Gmail to Outlook 2003."